Whether Claude is on in a Claude Tag Slack channel is decided by the nearest settings level that sets it, counting the channel and the levels above it. The same nearest-level rule governs three more values: `environment_id`, `guest_policy` and `model`. Together with that on/off boolean, `enabled`, and the two remaining members, `instructions` and `reply_mode`, they make six read-only values. Anthropic's public beta Terraform provider groups them under `settings` in `anthropic_beta_claude_tag_slack_channel`.

```hcl
output "all_settings" {
  value = data.anthropic_beta_claude_tag_slack_channel.example.settings
}
```